**JSON Schema 2020-12, the default dialect in MCP**

JSON Schema 2020-12 is the default dialect for the Model Context Protocol (MCP), which uses JSON Schema for validation throughout. In specification 2026-07-28, a schema with no `$schema` field is interpreted as 2020-12, like this one:

```json
{
  "type": "object",
  "properties": {
    "name": { "type": "string" },
    "age": { "type": "integer", "minimum": 0 }
  },
  "required": ["name"]
}
```

Implementors are RECOMMENDED to use 2020-12. Implementations MUST support at least this dialect and SHOULD document which additional dialects they support.